**Q: We tag Claude API requests per customer with the `anthropic-user-profile-id` header. We're adding Amazon Bedrock. Same header, every model?**

Both assumptions need changing. On Amazon Bedrock, the user profile ID (the `uprof_` value that attributes a request to an end customer) goes in the request body as a top-level `user_profile_id` field, in place of the header. Send it only to the Bedrock models and endpoints that accept it, since anywhere else it can produce a 400 error. Bedrock also lacks the `/v1/user_profiles` endpoints: create the profiles in a Claude API organization or one on Claude Platform on AWS, and link your AWS account to it before sending an ID. A successful Bedrock response doesn't confirm that the ID matches a profile.